Leila's team at a ticket reseller already keeps user sessions in its own store, with its own timeout rules, and she wants the new chat agent's conversations to live there too.

For a service shell, meaning an agent run as a web service, the `/scaffold-commerce-agent` command of the commerce-builder plugin copies `examples/demo_common/sessions.py` from `anthropics/commerce-agents`, plus `build_app`, `append_user_turn` and `stream_turn` from `host.py`. The app's store then goes behind a `SessionStore` subclass that overrides six storage methods: `read_state`, `write_state`, `read_messages`, `write_messages`, `delete` and `session_ids_for_user`.

Two rules shape her subclass. `write_state` is a compare-and-set on the version, so it writes only when the stored version matches the one expected. Expiry belongs to the store, which means her existing timeout rules keep deciding when a session ends.